# Keep, edit, delete: sorting a Claude Opus 5.5 request for Claude Fable 5.2

Go through a Messages API request field by field and place each item in one of three piles.

**Keep**
- Message and tool use patterns, which Claude Fable 5.2 shares with Claude Opus 5.5.
- Handling of thinking and tool choice. Adaptive thinking is always on for both models, and forced tool choice draws a 400 error from both.
- `speed: "fast"`, the fast mode setting, when the request goes to the Claude API or to Claude Models on Google Cloud. Both the Anthropic managed and the Google managed offerings accept it for Claude Fable 5.2, and Google Cloud sets the prices on the Google managed one.

**Edit**
- The model ID, shown here in Python. Start from `claude-opus-5-6` instead if that is the model in use.

```python
model = "claude-opus-5-5"  # Before
model = "claude-fable-5-2"  # After
```

- `effort`. Give it an explicit value. Left out, it means `medium` on Claude Opus 5.5 and `high` on Claude Fable 5.2, a shift that produces no error and appears only in cost, latency and results. Re-run the effort sweep on your own evals afterward.

**Delete**
- `speed` on Claude in Microsoft Foundry. Fast mode there is offered for deployments hosted on Anthropic and is reached by sending requests to a `claude-fable-5-2-fast` deployment.
- `speed: "fast"` in Claude Managed Agents, and on any platform or hosting option where fast mode isn't listed for the model you move to.
- `strict: true` and `output_config.format`, if your organization uses customer-managed encryption keys (CMEK). Claude Fable 5.2 lacks structured outputs in those organizations, although Claude Opus 5.5 has them, so validate the output in your own code.